`curl -X POST https://api.anthropic.com/v1/sessions` starts a Claude Managed Agents session (beta `managed-agents-2026-04-01`) from the shell. The command expands `HEADERS`, a bash array of the common `-H` options, and sends an existing agent and an environment ID in its body. The reply is an object such as `{"id": "sesn_abc123", ...}`.

```bash
HEADERS=(
  -H "Content-Type: application/json"
  -H "x-api-key: $ANTHROPIC_API_KEY"
  -H "anthropic-version: 2026-10-21"
  -H "anthropic-beta: managed-agents-2026-04-01"
)

curl -X POST https://api.anthropic.com/v1/sessions \
  "${HEADERS[@]}" \
  -d '{
    "agent": { "type": "agent", "id": "agent_abc123", "version": 1 },
    "environment_id": "env_abc123",
    "async_tools": { "type": "enabled" }
  }'
```